# Troubleshooting: Claude Code transcripts that vanish or stay too long

**A session disappeared from `/resume` without any notice.** Claude Code removes old transcripts in a background sweep governed by the `cleanupPeriodDays` setting. The sweep prints nothing, and a deleted session drops out of the `/resume` picker.

**Files older than `cleanupPeriodDays` are still there.** Claude Code sometimes postpones the sweep or skips it, so data can outlast the period.

**Claude Desktop or Cowork transcripts ignore the period.** This is the default behavior. For a session that was started or last continued in Claude Desktop or Cowork, Claude Code holds the transcript past the period, whatever `cleanupPeriodDays` says outside managed settings. In some cases, such as the HIPAA configuration, the period applies to these transcripts as well.

**Code tab transcripts never expire.** Claude Code keeps transcripts from Claude Desktop's Code tab at any age by default, except in cases such as a session deleted in Claude Desktop. Set `desktopSessionCleanupPeriodDays` in user or managed settings to a whole number of days. Its default and minimum, `0`, sets no age limit.

**The desktop limit is set, yet old transcripts remain.** Check three things:

1. Claude Desktop must be v4.16336.0 or later for the limit to reach sessions that the Code tab still lists.
2. Deletion requires a modification time older than both `desktopSessionCleanupPeriodDays` and `cleanupPeriodDays`. With the latter at its default of 30, a desktop limit of `7` keeps transcripts for 30 days.
3. Old sessions that the Code tab already lists can keep their transcripts for up to the longer of the two periods, counted from the day the limit takes effect.